**An HTTP 400 when editing a Claude Tag Bundle**

One reason a request to change a Claude Tag Bundle's name, description, or instructions comes back with status 400 is the Bundle itself. Certain Bundles, the named sets of access that Claude uses in Slack, are managed in claude.ai. The Claude API's beta Update Bundle endpoint refuses an update to any of these and responds with 400.